`/claude-api prompt-audit` is a command of Anthropic's claude-api skill that checks prompts, skills or tool descriptions for prompting anti-patterns, which are instructions that hobble frontier Claude models and can inadvertently increase costs. It is run in Claude Code:

```
/claude-api prompt-audit
```

The audit covers anything in the working directory. That includes application code that calls the Claude API and Claude Code's own configuration, such as CLAUDE.md or skills.